Falcon is FutureHouse's AI agent for deeper analysis and report generation. It has access to several specialized scientific databases, such as OpenTargets, and produces comprehensive structured reports with abstracts and conclusions. Falcon suits researchers who need a thorough literature review or a high-level synthesis, and it is particularly valuable for those exploring new domains.